**Build with WordPress: An Overview**

Build with WordPress is a plugin in the Claude plugin marketplace on claude.com. Its listing describes its purpose as crafting production-grade WordPress sites and applications, with a scope that runs from themes and plugins to commerce and deployment.

*What can be built.* The plugin lets a user build four kinds of thing with Claude: WordPress themes, WordPress plugins, custom blocks and online stores. The word "plugin" has two meanings here. Build with WordPress is itself a plugin for Claude, and WordPress plugins are among the things it helps produce. According to the listing, Claude writes "clean, well-structured code" whether the user is scaffolding a block plugin, making changes to a theme, adding commerce to a site or starting a brand new project. Those cases cover both new work and changes to something that already exists.

*The site builder.* One tool included in the plugin is a guided site builder, which takes the user from an idea to a working site.

*The site auditor.* A second included tool, the site auditor, examines a site in three areas: accessibility, design and performance. The listing states that the auditor does more than report problems. It fixes what it finds, then re-checks until everything passes.